Cost is limited to whatever a person's carrier normally charges for calls, text messages, or data, and those standard rates may apply. Beyond that, there is no fee for talking with a trained responder or for building a personal plan to stay safe. Both crisis support options that Claude may show, the crisis helplines and the safety plan from the nonprofit Koko, are provided free.